Blast Radius, the Claude Code mod that holds a risky shell command behind Proceed and Cancel buttons, gives Cancel the focus when its pane opens. Pressing Enter at that point refuses the command rather than running it. If an error occurs while the command is being held, the command is refused as well. When holds overlap, the mod queues them, and the buttons always answer the command that is being shown.